**Q: Untrusted memory file, updated mid-session. What are my options for getting the new contents to Claude?**

There are two, and both deliver the text through a `tool_result` block, the only place for text your user wouldn't expect Claude to trust.

1. Tell Claude to read the file with a tool, and don't include the file's text in that request to read it.
2. Write the tool call yourself. After the next user message, append an `assistant` message with a `tool_use` block, then a `user` message whose `tool_result` block holds the file's text.

Use either one when you first load the file and again whenever it changes. Both add content at the end of the conversation, which suits Claude models with preserved thinking, such as Claude Fable 5.1, where earlier messages should stay unchanged.